**I'm new to administering Claude Code. What are my options for controlling its configuration centrally?**

Claude Code gives you two approaches, and they differ in how the configuration reaches the user.

With **server-managed settings**, the configuration comes from Anthropic's servers. An Owner defines it in the claude.ai console, and it is available on Claude for Teams and Claude for Enterprise plans.

With **endpoint-managed settings**, you deploy the configuration directly to devices. The delivery routes are MDM (mobile device management) configuration profiles, native OS policies such as macOS managed preferences and the Windows registry, or managed settings files placed on the device.